The people-report skill in the human-resources plugin of Anthropic's knowledge-work-plugins repository changes its instructions when connectors are available. If an HRIS (human resources information system) is connected, written `~~HRIS` in the skill, Claude is told to pull live employee data covering headcount, tenure, department and level, and to generate reports without a CSV upload. If a chat tool (`~~chat`) is connected, Claude is told to offer to share the report summary in a relevant channel.